**The event stream in Claude Managed Agents**

The Claude Managed Agents event stream delivers a session's events over SSE (server-sent events) at:

```
/v1/sessions/:id/events/stream?beta=true
```

Open it before sending events, because only events that occur after opening are delivered. Past events are listed at `/v1/sessions/:id/events` and can be filtered with `types[]=`. Reconnecting follows three steps: open the stream, list the history to seed a set of seen IDs, and then tail live events while skipping any already seen.